**Q: We've got several tabs open while using the Claude Messages API browser toolset. How does a navigation or a console read know which one it applies to?**

Both input types have a `tab_id` field that names the tab to act on. In `BrowserNavigateInput` (for the `navigate` tool) and `BrowserReadConsoleInput` (for the `read_console` tool), `tab_id` is an optional string or null. When it is omitted, the action defaults to the active tab.

This `navigate` input, for example, has no `tab_id`, so it reloads the active tab:

```json
{"url": "reload"}
```

Tab identifiers come from other tools in the toolset. The `list_tabs` tool lists all open tabs with each tab's tab_id, title and URL, and `new_tab` returns the tab_id of the tab it opens.